**`forceLoginMethod` and `forceLoginOrgUUID` for claude.ai logins**

`forceLoginMethod` and `forceLoginOrgUUID`, set together in Claude Code's managed settings, require developers' claude.ai logins to belong to a specific Anthropic organization. `forceLoginOrgUUID` holds the organization ID, which Claude for Teams and Claude for Enterprise organizations find at claude.ai/admin-settings/organization. Setting `forceLoginMethod` to `"claudeai"` directs developers to claude.ai sign-in.

```json
{
  "forceLoginMethod": "claudeai",
  "forceLoginOrgUUID": ["xxxxxxxx-xxxx-xxxx-xxxx-xxxxxxxxxxxx"]
}
```